Who pays when an app on an Apple platform sends prompts to Claude through Apple's Foundation Models framework? The charges land on the developer's own Anthropic account, at the Claude API's standard pricing. Check that the organization holds available credits or has an active billing method. These terms cover all usage that goes through Claude for Foundation Models, the Swift package now in beta.